**Troubleshooting: a Files API plan for Managed Agents has no match on Microsoft Foundry**

*Situation.* A team analyses survey spreadsheets with Claude. On the Claude API it uploads each spreadsheet through the Files API, which stores the file and returns a `file_id`, and mounts it in the sandbox of a Managed Agents session. Asked to run the same workflow on Microsoft Foundry (hosted on Anthropic), the team finds no Files API support listed for Managed Agents.

*Cause.* Foundry is the exception among Files API platforms. Its only entry is the Messages API, with the status Available on all models. Managed Agents has no entry there.

*What the other platforms offer.* The Claude API, Claude Platform on AWS, and Claude Models on Google Cloud (Anthropic managed) match one another. On each, the Files API is Available for the Messages API and for Managed Agents, on all models.

*Options.*

1. Keep the agent design and run it on one of those three platforms, where uploaded files can be mounted read-only under `/mnt/session/uploads`.
2. Stay on Foundry and restructure around Messages requests, referring to each upload by `file_id` in a `document`, `image` or `container_upload` block. Match the block to the file, because a mismatch such as an image file in a document block returns a 400 error.

*Cleanup after the change.* Abandoning a workflow does not remove its uploads. A file stored through `/v1/files` stays until it is explicitly deleted or reaches its configured expiration, and the Files API is not eligible for zero data retention. List the spreadsheets uploaded for the old workflow and delete the unneeded ones. Listing and deleting are free, and an organization's storage limit is 1 TB.